Mei, a network engineer, wants to know how often commands run by Claude Code tried to reach destinations that were refused. Her filter for counts greater than zero matches nothing in telemetry from v2.1.311 machines.

The field's type is a likely cause. On `claude_code.safety_event`, the OpenTelemetry event from Claude Code v2.1.307 through v2.1.311, `sandbox_violation_count` is a string from `"0"` to `"20"`. It counts the distinct connections or requests from the call's command that the sandbox's network proxy refused. Refusals are counted for a sandboxed command that finished in the foreground.

Mei should filter for a value that is present and isn't `"0"`. She can also check `sandbox_enabled`, which is `"true"` if sandboxing is on for the session and `"false"` otherwise. The query suits existing data only, since v2.1.312 and later don't send this event.